**Got a 404 with `rbac_role_not_found` from a Claude API organization call. Cause?**

The ID you supplied doesn't match any RBAC Role that the API could find. The Claude API's Organization reference describes this error as "No RBAC Role with this ID was found." It is returned with HTTP status 404, and its `details` field is an `RBACRoleNotFoundErrorDetails` object whose `error_code` is `"rbac_role_not_found"`. Since the error is about the role's ID, that value in your request is the thing to check.